"Do we need new API calls for this?" asks a developer at a proposal-drafting service for engineering consultancies. The codebase already flags clients for zero data retention (ZDR), and now a client should get Anthropic's frontier safeguards.

The marking call already exists. On the Claude API, the request that marks a user profile as eligible for Enterprise Frontier Safeguards (EFS) is the same request as for ZDR. If the consultancy already has a user profile, the developer marks that one. A new profile is created only when the customer has none, and in that case creating and marking can be done in one request.

Afterward, the user profile ID is saved with the service's own customer record. It's needed to check approval with `GET /v1/user_profiles/{id}` and to fill the `anthropic-user-profile-id` header on the customer's requests.